The Cyber Verification Program comes with a check for organizations that use Enterprise Frontier Safeguards (EFS) on Amazon Bedrock. Before using the program, find out what it needs on this platform, meaning Bedrock specifically. EFS on Bedrock is in beta, and customers get access to it and set it up through AWS instead of the Claude Console.